The tax-season-organizer skill in Anthropic's small-business plugin attributes each Xero bill to the year it was paid rather than the year it was dated. Its guide explains that 1099 totals go by payment date, so a bill dated in December and paid in January belongs to the later year. Claude reads the payment date from the bill's payments, or from `fully_paid_on_date` where the connector exposes it, pulls bills from both calendar years around the boundary, and sums per contact by payment year.